`output_config={"effort": "low"}`, shown in Python SDK form, comes first among the options for speeding up slow Claude Sonnet 5.6 responses on the Messages API. Effort is the request parameter that controls how much the model thinks. If responses remain too slow at `low`, the second option is to prompt the model to think less. That step has a cost: it can lower quality on Claude Sonnet 5.6, especially for tasks that need reasoning.